**The `https://sts.amazonaws.com/` claim in rule conditions**

`https://sts.amazonaws.com/` is the name of a token claim that contains an `aws_account` field. A Workload Identity Federation rule for the Claude API can match that field with a CEL `condition`, which pins the rule to a single AWS account ID. The condition is a second check that works alongside `subject_prefix`, the rule's subject-matching field, and it guards against a prefix that was misconfigured.